An aquarium's audio-guide chatbot has a homemade cost dashboard that multiplies one input count by one price. Since prompt caching was switched on for the long species handbook in the system prompt, the dashboard shows very few input tokens, and the developer doubts the number.

A Claude API response divides input across three `usage` fields, each priced differently. `input_tokens` covers only the uncached tokens, billed at full cost. `cache_creation_input_tokens` covers tokens written to the prompt cache, at roughly 1.25x cost. `cache_read_input_tokens` covers tokens served from the cache, at a reduced price that differs by model. The dashboard needs all three, which the Anthropic Python SDK exposes like this:

```python
uncached = response.usage.input_tokens
written = response.usage.cache_creation_input_tokens
read = response.usage.cache_read_input_tokens
```

The rate for `read` has to be stored per model rather than as one constant.